The monitoring vendor for a solar-panel installer's quoting tool announces that the current ingest secret will be revoked on Friday. The on-call engineer updates it in Terraform, using a personal key scoped to the organization.

That is the wrong credential for the job. To change workspace members, external keys or OpenTelemetry destinations with the Anthropic Terraform provider on the Claude API, the provider block should have a credential with the `org:admin` OAuth scope. A federation profile whose rule has `org:admin` works, and so does a login made with `--scope org:admin`.

The harm can show up late. If an apply replaces the credentials of an `anthropic_telemetry_destination` and the API refuses the organization-scoped personal or service account key, the destination keeps its old credentials. Its exports stop once the observability platform revokes them. He should rerun the apply with `org:admin` before Friday.